"> Render" is a toggle that the full `/claude-api hillclimb` eval viewer adds by itself to certain code blocks in a Claude app's transcript. It applies to a fenced block tagged `html`, `svg` or `json` inside an assistant turn's `content`, and the runner writes nothing extra to get it. One condition applies: the turn must carry no `attachments`, because a turn with attachments has the toggle suppressed. The lite report offers no such rendering.